Looking back over the quarter, Elena, who runs a reliability program, has a feeling that the same kinds of outages keep coming back under different names. She wants to group the repeats together and bring the team recommendations that fix the underlying pattern rather than one more symptom.

The Rootly plugin for Claude includes `retro-analyst`, which its marketplace listing calls a reliability pattern analyst. It is built for retrospectives, the reviews teams hold after incidents; for recurring-incident clustering, which groups incidents that keep recurring; and for systemic improvement recommendations. Elena's question spans all three, so `retro-analyst` is the part of the plugin that fits her quarterly review. It sits on the retrospective side of the Rootly plugin, whose listing says it helps teams learn from post-mortems.